Copying settings from an old project, a developer sets up a flight-rebooking assistant on Claude Opus 5.5. She wants it to weigh each seat-availability result before searching again, and she wonders whether the string `interleaved-thinking-2025-05-14` from the old project has to come along.

The string is the beta header for interleaved thinking, which lets Claude reason between tool calls. It is listed as required on the Messages API for exactly two models, Claude Haiku 4.5 and Claude Opus 4.5, and those two also need the deprecated extended thinking.

Models whose status is Available are not listed as needing the header. That group includes Claude Opus 5.5, Claude Sonnet 5 and Claude Haiku 5.5. For her Claude Opus 5.5 assistant, interleaved thinking is on by default on the Messages API as part of adaptive thinking, so the old string can stay behind.